**Why `maxLength` isn't moved into the description in Java**

Developers used to seeing a `maxLength` or `minimum` constraint dropped from a Claude structured outputs schema and noted in the field's description will get a rejection in Java. That rewriting is schema transformation, which most SDK helpers perform and the Claude Java SDK omits. What meets the unsupported constraint in Java is local schema validation, run on the schema that `outputConfig(Class<T>)` derives from your class.